**Q: Got handed an ID starting with `wrkspc_` along with my Claude API key. Where does it go in Python?**

An ID of the form `wrkspc_...` identifies a workspace, and it goes in the `anthropic-workspace-id` header. That header names the workspace when your API key is not scoped to one workspace. In the Anthropic Python SDK, you set it through the client's `default_headers` argument:

```python
import anthropic

client = anthropic.Anthropic(
    default_headers={"anthropic-workspace-id": "wrkspc_..."}
)
```

Replace `wrkspc_...` with the full ID you were given. The workspace ID is separate from the credential itself, which this client still resolves from the environment, for example from the `ANTHROPIC_API_KEY` variable.